**Q: I'm building a Claude plugin with a few skills and a slash command. Will it behave the same in claude.ai chat, Cowork, and Claude Code?**

Not entirely. A plugin is a folder that packages skills, MCP connectors, commands, and agents, and each Claude app loads a different subset of those components. Design for the narrowest app you care about.

Your two component types are the safe ones, because skills and commands load in chat, Cowork, and Claude Code. The difference is in how a command is triggered. In Cowork and Claude Code, the user runs it by typing its name, such as `/expense-reports:summarize`. In chat, the command loads as a skill, and Claude applies it when the task fits.